**Giving the worker's user write access to the memory parent directory**

Your worker creates a directory for each memory store that a self-hosted Claude Managed Agents session attaches, so its user needs a writable parent directory already in place at startup. macOS hosts get there by their own procedure, using the data volume and `/etc/synthetic.conf`. On other supported hosts in this beta feature, one line creates the parent, `/mnt/memory`, and hands it to that user:

```bash
sudo mkdir -p /mnt/memory && sudo chown "$USER" /mnt/memory
```